Widening the date range is the remedy to try when a project ID that begins with `claude_proj_` has no name. The range can reach back to January 1, 2026, and it helps only if the project had chat activity outside the dates first requested. The reason is that projects with no chat activity from `starting_date` to `ending_date` are omitted by Get Chat Project Usage, the name lookup for these IDs in project reports from Claude Platform's Usage and Cost Analytics API (beta, header `analytics-usage-cost-2026-08-24`).